# Upgrade checklist: Claude in Chrome, VS Code and Code Review with Claude Code 2.1.319

Version 2.1.319 of Claude Code came out on November 6, 2026. Go through this list if you use its browser tools, its VS Code integration or Code Review.

## Claude in Chrome

- [ ] **Search your prompts and skills for `shortcuts_list` and `shortcuts_execute`.** These two tools listed and started shortcuts saved in the extension. The release removed both from Claude Code's built-in Claude in Chrome tools, so instructions that name them need rewriting.
- [ ] **Adjust where you look for `javascript_tool` output.** Results of up to 60,000 characters began staying in the conversation, where previously they were saved to a file.

## VS Code

- [ ] **Expect some links to appear as plain text.** When a link in one of Claude's replies pointed at a Claude sign-in, connector or API address, VS Code was changed to display it as text along with the address. Such a link no longer opened in the browser.

## Code Review

- [ ] **Recheck All repositories after unlinking a GitHub organization.** From this release, unlinking the organization also turned its All repositories setting off.
- [ ] **Turn the setting on by hand after relinking.** It stayed off when the organization was linked again, until someone switched it back on.

To see whether an installation is on this version or a later one, run:

```bash
claude --version
```